Resumable Messages, a beta feature of the Claude API, changes how you proceed on a message thread (also beta) after certain stops. When a thread request enables it, the steps following a `max_tokens`, `server_timeout`, or `pause_turn` stop differ from the standard thread steps. In that case, follow the Resumable Messages instructions for message threads.